**Q: I've got a main agent doing heavy debugging and a subagent that only looks up files. Do they have to share one reasoning level in the Claude Agent SDK? And what happens if I never set one?**

They don't have to share. The `effort` option, which controls how much reasoning Claude applies, can be set in two places. Put it in the top-level `query()` options to set the level for the session. To give one subagent its own level, use the `effort` field on that subagent's `AgentDefinition`, which overrides the session level. In your case the session could run at `"high"` and the lookup subagent at `"low"`.

If you leave `effort` unset, Claude Code resolves the effort level itself. Note that not all models support the parameter.